Developers who handle protected health information (PHI) under HIPAA can have Claude's tool arguments validated against a schema, provided that no PHI is written into the tool schema definitions. The Claude API feature that offers this validation is strict tool use, switched on with `strict: true` in a tool definition. Its HIPAA status is eligible, with the schema rule attached.